An invoice-reading pipeline fetches identity tokens from SPIRE, and by habit its developer fills in the audience with the pipeline's own service name. Now the pipeline must call the Claude API, and the developer wonders what to put there.

For Anthropic's Workload Identity Federation, the audience of a JWT-SVID (the signed token carrying a SPIFFE workload's identity) is always the same:

```text
https://api.anthropic.com
```

The SPIFFE Workload API has the caller supply `aud` at fetch time, so the pipeline must ask for this value itself. It belongs in three places. If spiffe-helper retrieves the token, it goes in `jwt_audience`. A Workload API `FetchJWTSVID` call passes it as the requested audience. On Anthropic's side, the `audience` matcher of the federation rule, which matches the workload's token, uses the identical string.